Complete, parsed arguments for a tool call are available to Ruby code without joining streamed JSON fragments by hand. When a Claude API request is streamed through `client.messages.stream` with `tools:`, the Ruby SDK keeps the parsed input in the accumulated message. Walk through that message's content, select blocks whose `type` equals the symbol `:tool_use`, and read `input` from each.

```ruby
stream.accumulated_message.content.each { |block| puts block.input if block.type == :tool_use }
```